**Our app calls Claude directly but also ships on several clouds. What Messages payload size works everywhere?**

Design to 20 MB, the Amazon Bedrock limit, if Bedrock is among your targets. The first-party Claude API accepts Messages requests up to 128 MB, and each cloud platform allows far less:

| Platform | Limit |
| --- | --- |
| Amazon Bedrock | 20 MB |
| Claude Models on Google Cloud (Google managed) | 30 MB |
| Claude Platform on AWS | 32 MB |
| Claude Models on Google Cloud (Anthropic managed) | 32 MB |
| Microsoft Foundry | 32 MB |

The 32 MB figures cover Messages and Token Counting requests. A 31 MB request would therefore fit those three platforms but neither partner-operated one. Confirm current values in each platform's documentation.